The class balance check in Claude Platform's eval health checklist includes a preference about metrics. When a classification-style eval contains both positive and negative cases, precision, recall and specificity are preferred to accuracy alone. Precision is the share of predicted positives that are correct, recall is the share of actual positives found, and specificity is the share of actual negatives correctly rejected. The preference is conditional on both kinds of case being present in the set.